Employees typically access just 4% of the data they are granted, according to Cyera's research across 2.4 million workers, but an AI agent can use anything its permissions allow. That gap raised the stakes when Cyera brought Claude Cowork to 1,500 employees and put Snowflake in front of people who had never queried it. The company pointed its own security platform at itself, mapped which people could reach which Snowflake tables, and re-scoped permissions as required. Principal Technologist Joe Tustin calls the approach "Cyera on Cyera."